Before people at IDC Research (IDC) edit, proof and publish marketing content, much of it has already been drafted, tuned for search engines and AI answer engines (SEO/AEO), and compared with buyer personas and IDC's own research. Anthropic's article of October 28, 2026 attributed those earlier steps to an assistant that IDC's content marketing team built in Claude.